Balancing context efficiency against comprehensive guidance when needed is the aim of progressive disclosure patterns. Environment variables are the means of keeping configurations portable. These two practices, together with security-first development, are the stated emphases of a toolkit for Claude Code plugin authors: the Plugin Developer Toolkit, which appears in the claude.com plugin marketplace under the identifier plugin-dev.